For questions about profit and loss, income, expenses, invoices, bills, payments, accounts or vendors held in QuickBooks Online, the Windsor.ai for Finance plugin gives Claude a dedicated skill. It can both analyze the books and update them through Windsor.ai, and it is simply called `quickbooks`.